**I assumed PaidSync's conversion tag check only handles Google's own tags. Does it skip Meta and TikTok?**

It does not skip them. According to PaidSync's listing, the `gtm-conversion-tags-check` skill in the Google Tag Manager Skills by PaidSync.ai plugin checks every conversion tag in a Google Tag Manager container. On the Google side, that includes Google Ads conversion tags, the Conversion Linker and GA4 events. Beyond Google, it covers Meta, LinkedIn, TikTok and Microsoft UET event tags. For each of these tags, the skill also looks at the trigger it fires on. The plugin is listed in the Claude marketplace.